Why does some usage show neither `global` nor `us` when a Claude Console organization groups its legacy Usage and Cost API report by `inference_geo`, the data residency dimension? Models older than Claude Opus 4.6 and Claude Sonnet 4.6, released before February 2026, lack support for the `inference_geo` request parameter. For them, `/v1/organizations/usage_report/messages` returns `"not_available"`. The same value is accepted as a filter, so `inference_geos[]=not_available` targets exactly those models. The beta Usage and Cost Analytics API is recommended for anything newly built.